**`"access_type": "passthrough"` for API resellers using Linked billing (beta)**

`passthrough` is the `access_type` value that an organization reselling Claude API access sends when it creates a customer's user profile for Linked billing, Claude Platform's beta feature for billing requests to a customer's Claude organization. It's one of two profile types. The other, `application`, is what you get when the field is omitted. A reseller adds this to the profile creation request:

```json
{
  "access_type": "passthrough"
}
```